**Q: The Compliance API shows our Claude Science Modal workspace allowlist went to an empty list. So all Modal workspaces are blocked now?**

It means the opposite. For the update type `claude_science_modal_workspace_allowlist_changed`, an empty list and null both mean that any workspace is allowed. This type appears in the `updates` array of a `ClaudeOrganizationSettingsUpdated` activity and records a change to the Modal cloud compute workspace allowlist for the standalone Claude Science desktop app. Its values are arrays of the Modal workspace names that members can connect to.

```json
{
  "type": "claude_science_modal_workspace_allowlist_changed",
  "previous_value": ["research-team"],
  "current_value": []
}
```

Here the organization went from permitting one workspace to permitting any. Don't carry over the rule from `claude_science_network_allowlist_changed`, where null and an empty list have different meanings.